**What `{"type": "auto"}` permits**

`{"type": "auto"}` is the `tool_choice` value in the Claude Messages API that permits every outcome: a call to any provided tool, or a reply with no tool call. With `get_order_info`, `send_email` and `create_invoice` defined in `tools`, Claude picks one of those three or responds directly. The value works on every Claude model and is the default when tools are provided. In a Python SDK call to `client.messages.create`, it is written as:

```python
tool_choice={"type": "auto"},
```